**When a flag and a block hit the same ad**

A made-up sportsbook ad running in New Jersey without a helpline matched two rules: `3.1b_text_coverage_medium`, whose action is flag, and `5.1_nj_gambling_helpline`, whose action is block. The rule engine's decision was block, the same outcome seen for other samples where block rules and flag rules fired together. Samples with an empty list of fired rules were approved. These results come from the labeled-sample evaluation in "Content policy enforcement with Claude", a Claude Cookbook guide in which Claude extracts fields and a deterministic engine decides. Its policies are synthetic and do not reflect real advertising requirements.